**We haven't accepted the ZDR terms yet. Are user profiles blocked until we do?**

No. You can create user profiles and send their IDs on requests to Claude without accepting the Platform Zero Data Retention terms. The terms are needed for something else: offering zero data retention (ZDR) to your end customers in promptable offerings on certain models. For that, you must accept the terms and check which end customers are eligible.

This means your engineers can build profile creation and start attaching user profile IDs to requests before the terms are accepted. Doing so doesn't give anyone ZDR. Not all end customers are eligible, and having a user profile doesn't make one eligible.